`resources/list` is the existing Model Context Protocol (MCP) operation for listing Resources, and it is flat. The MCP Filesystems Working Group charter commits the group to investigate hierarchy-aware listing scoped to a URI. The investigation includes an operation that enumerates one level below a URI, analogous to `readdir`, and traversal of a whole subtree. It also covers how both of these relate to `resources/list`. The charter describes them as work to investigate for one or more Extensions Track SEPs (MCP proposals).